**When a device drops the Enterprise Admin Console's configuration**

Claude Desktop on third-party (3P) can disregard the settings that administrators edit in the Enterprise Admin Console on claude.ai. A device that had been running on the console's configuration can also abandon it the next time the app launches. Both behaviors have the same cause in the device's MDM (mobile device management) profile: the profile contains a key that restricts the deployment mode.